"Continue with email" is the sign-in option that keeps existing accounts reachable for university users who are not added to their university's single sign-on (SSO) application. It covers Free, Pro, and Team accounts registered with a university email, and it works this way only while "Enforce SSO for Claude.ai" is not enabled on the Claude for Education account. Once that setting is enabled, these users cannot access the accounts.